**"Adaptive by default" versus "adaptive only"**

*I keep hearing both phrases about recent Claude models. Are they the same claim? Which models does each one cover?*

They are two separate rules on the Claude API, and the second covers fewer models.

The default applies to Opus 5 and later and Sonnet 5 and later. When a request has no `thinking` parameter at all, those models run with adaptive thinking, the mode you would otherwise request with `thinking: {type: "adaptive"}`.

The restriction applies to three of them: Claude Opus 5.6, Claude Sonnet 5.6 and Claude Opus 5.5. These accept no setting other than adaptive. Sending `disabled` returns a 400, and so does sending `budget_tokens`. For those three, your choices are to state adaptive explicitly or to omit `thinking`, and both give you adaptive thinking.